**Comparison: Admin Alerts and User Alerts in Claude Enterprise**

Spend alerts are one of four analytics and cost controls that Anthropic announced for Claude Enterprise to give admins more visibility and control over Claude spend. The other three are usage and cost by group and user, Claude Code value and usage tabs, and questions in plain language. A spend alert is a notification sent at a set percentage threshold, and the thresholds differ by audience.

| | Admins | Users |
|---|---|---|
| First notification | 75% | 75% |
| Second notification | 90% | 95% |

Both audiences get a first notice at 75%. The second notice is where they part. Admins are notified at 75% and 90% of an organization spend limit, while users are notified at 75% and 95%.

For admins, Anthropic's illustration of the feature shows the Updates tab of Admin Notifications with a notice about approaching the spend limit at 90%, alongside Dismiss and Manage options.

For users, the notifications arrive in the app. A user who needs more room can request an increase without leaving Claude.

Two APIs sit alongside the alerts, and they do different jobs. The Analytics API provides the same usage and cost data that the Claude Enterprise analytics show. The Admin API lets admins script spend limits across many groups.